**A writing studio with a clip maker**

A creative suite built on Claude has a writing pane and a clip maker. In the writing pane, a user asks for a document, then highlights any paragraph and says how to change it. In the clip maker, a user describes a scene and receives a video. The developer wonders whether producing files in place of chat replies changes how the suite is categorized.

Both features match typical promptable offerings on Claude Platform, which labels offerings promptable or non-promptable by what end customers can do. The writing pane is an open-ended drafting tool: end customers request a document, direct edits to any part of it, and get text on any subject they steer it to. The clip maker is a video generator: end customers describe any scene and get a video of whatever they described. The developer should classify each as promptable.